The `/fork` confirmation in Claude Code is a single line describing the background copy just created. It shows the copy's state, such as `session running`, the name of its row in agent view (research preview), and its session ID for use with `claude attach`. Clicking the name switches you into the copy: the current session moves to the background, the same as pressing `←`, and agent view opens the copy's session.